Novelists use a continuity checker in which a Claude prompt reads a manuscript and writes a store of character facts. The eval then asks questions against that store. The developer plans to tune the prompt that writes the store and has scored one store as her starting point.

One store is too few. A stochastic generation step sits between the thing she edits and the thing she scores, so the same prompt can produce a better or worse store by chance. The `/claude-api hillclimb` workflow calls this build variance and measures it whenever the scored artifact is generated from the tuned one, whether a memory store, a retrieval index or a synthesized corpus.

The check happens before round 1 of the edit-and-rerun loop. She rebuilds the baseline store two or three times with the prompt unchanged, then scores every build in the same way.